If a workspace on Claude Platform on AWS has been in use for a while, its stored data will still be under Anthropic's key after you attach your own AWS KMS key. Starting from a newly created workspace avoids that situation, and it's the preferred route when setting up a customer-managed encryption key (CMEK). An older workspace can still qualify, provided that no key is attached to it. The Default Workspace never qualifies.